Three engineers at a dental-supply distributor each wrote their own loop for reading a reordering agent's events. One relies on a timeout, one counts messages, and one quits at any pause. They want a single shared TypeScript version.

Claude Managed Agents has a compact pattern for this. Here `stream` comes from the SDK's `client.beta.sessions.events.stream()`, and `handle` is the team's own function:

```ts
const stream = await client.beta.sessions.events.stream(session.id)

for await (const event of stream) {
  handle(event)
  if (event.type === 'session.status_terminated') break
  if (event.type === 'session.status_idle') {
    if (event.stop_reason.type === 'requires_action') continue
    break
  }
}
```

Every event reaches `handle` first. Termination ends the loop. An idle event with `requires_action` means the agent is waiting on the client, so the loop continues; the final `break` covers `end_turn`, `retries_exhausted` and `budget_reached`. On self-hosted sandboxes, a `requires_action` idle with no tool call to answer signals a failed worker, so don't `continue` on it forever.